The `final_integration_test` element of `BUILD_PLAN_TEMPLATE.md`, in the archived anthropics/riv2025-long-horizon-coding-agent-demo repository, asks for 8-12 end-to-end user scenarios that exercise the full application. Each scenario should contain a description of the workflow, step-by-step actions, and the expected outcomes at each step. The template states that these scenarios become the demo agent's acceptance criteria and guide its test writing.